**Glossary: terms in a Claude API latency report**

These terms appear when an application built on the Claude API is tuned for a shorter wait, by hand or with the `/claude-api latency-optimize` subcommand.

**Target.** A goal such as "p90 under 10 s". The wording supplies the metric and the percentile (p90 is the 90th percentile), and the changes that move that metric are tried first. Every result is reported plainly as meeting the target or missing it. That judgment requires timing data large enough to show the chosen percentile, so check the data first. Once a result meets the target, going further is the developer's call.

**Win.** A change for which the project's eval shows that quality held and a measurement shows that the wait fell, on this workload.

**Side-by-side check.** A cheap quality check for a project with no eval: old outputs and new outputs placed next to each other for a sample of real inputs. It does not replace an eval.

**Direction.** What a timing shows when no eval backs it. Results supported only by a side-by-side check are directions and are never reported as wins.

**"Quality not checked".** The label on any result without an eval, including results that had a side-by-side check. The developer may ship such a change, but the label travels with the diff, the report and any commit message.

**Gain.** A number of seconds that was measured. An unmeasured estimate is not quoted as a gain.

**Measuring budget.** Money for the billed runs that time changes. It says nothing about what each task may cost afterwards.

**Cost limit per task.** A separate choice. Unless the developer names a limit or says speed at any price, the limit is no extra cost. A change that costs more stays a proposal with a price attached until a chosen limit covers it.